The iframe-sandbox reference (`references/iframe-sandbox.md`) belongs to the `build-mcp-app` skill in Anthropic's mcp-server-dev plugin. It explains that MCP-app widgets, the interactive UI an MCP server renders inline in chat, run inside a sandboxed `<iframe>` in the host, such as Claude Desktop or claude.ai. The sandbox and Content Security Policy (CSP) attributes lock down what a widget can do. According to the reference, every problem it lists was observed failing with a silent blank iframe until the fix was applied, and the error showed up only in the iframe's own devtools console, not in the host's.